Ten years of town council minutes add up to about 650,000 words, and a civic-tech volunteer wants to search them in a single prompt. His rule of thumb, three-quarters of a word per token, says the archive fits inside a 1M-token context window.

That rule reflects older Claude models, which fit about 750k words into 1M tokens. The current tokenizer (the component that splits text into tokens) was introduced with Claude Opus 4.7, and on it 1M tokens corresponds to roughly 555k words, or about 2.5M Unicode characters.

By that measure, 650,000 words overshoots a 1M window by a wide margin. The volunteer can size his input against about 555k words or 2.5M characters, and drop the oldest years or split the archive in two. These figures are approximations, so some headroom is sensible.